**Go SDK: `NewThread` and `thread.Send`**

`client.Beta.Messages.NewThread` is the Go SDK call that creates a message thread helper for the Claude Messages API. A message thread (beta) is a conversation that the API stores for a short time so that follow-up requests carry only new messages. `NewThread` accepts `anthropic.BetaMessageThreadCreateParams`. The helper's `Send` method takes `ctx` and `anthropic.BetaMessageThreadSendParams` and sends one turn. Both require `github.com/anthropics/anthropic-sdk-go/v2` v2.2.0 or later.

```go
thread := client.Beta.Messages.NewThread(anthropic.BetaMessageThreadCreateParams{...})
thread.Send(ctx, anthropic.BetaMessageThreadSendParams{...})
```